When parallel work touches the same code, the result is a merge conflict, resolved as it would be in any other PR (pull request). This applies even though a coordinator keeps the work organized. Every worker has a separate branch and a separate copy of the repo, and each one runs as a Claude Code cloud session. Anthropic calls these workers threads, and they do the work in redesigned Claude projects.